**Three kinds of operational work in the Tines 3B connector, compared**

Tines 3B is, according to its listing in the Claude marketplace, an AI-native platform for building agents, apps, and automations. Besides building workflows, its connector for Claude handles three other kinds of work, which differ in what Claude acts on.

| Area | What Claude does | Tools include |
|---|---|---|
| Run and debug | Triggers workflows and inspects runs, executions, outputs, and logs | `execute`, `get_execution`, `get_execution_logs` |
| Manage connectors and skills | Connects steps to third-party apps, tests connections, and creates or publishes reusable Agent Skills | `connect_step_to_app`, `disconnect_step_from_app`, `get_connector_docs`, `create_skill` |
| Administer and report | Manages users, roles, and service accounts, and pulls usage and dependency reports | See below |

Running and debugging is concerned with a workflow's behavior: Claude starts it and examines what happened. Connector and skill management is concerned with what a workflow step is linked to and what can be reused.

The third area looks at the tenant more broadly and has two halves. On the administrative side, tools include `create_role`, `delete_role`, `create_user_group`, `delete_user_group`, `deactivate_user`, `create_service_account`, `create_service_account_federation`, `delete_service_account_federation`, and `delete_oidc_provider`. On the reporting side, they include `get_ai_report`, `get_billable_usage_report`, `get_connectors_report`, and `get_dependencies_report`.